**Privacy masking in the Zoom Cobrowse SDK**

Privacy masking is the Zoom Cobrowse SDK feature that hides sensitive fields on the customer's page from agents. It supports text nodes, form inputs and select elements. It does not support `<img>` elements or links. The `zoom-cobrowse-sdk` skill in the partner-built Zoom plugin (anthropics/knowledge-work-plugins) shows it configured through the `piiMask` setting:

```javascript
const settings = {
  piiMask: {
    maskType: "custom_input",           // Mask specific fields
    maskCssSelectors: ".pii-mask, #ssn", // CSS selectors
    maskHTMLAttributes: "data-sensitive=true" // HTML attributes
  }
};
```